**The model wants a skill file that isn't in the entry**

*While running an MCP-served skill, the model asked for a file in the skill's directory that isn't in `resources`. It's the same server and the same folder, so I assumed I could just read it. Wrong?*

Wrong under SEP-2640, the MCP Skills Extension proposal (created 2026-04-23, status Final). A skill's `resources` array is complete: it names every file of the skill. An unlisted file is therefore a change to the skill. While a host is acting on a skill (from loading its `SKILL.md` into context until, at the earliest, that file leaves context), it MUST resolve reads of the skill's files only to URIs in that entry's `resources`. Reading an unlisted file within the skill MUST be treated as a verification failure, equivalent to a digest mismatch.